A retired teacher has added a weather tool to Claude on her grandson's advice, and she worries that she will have to learn commands or pick the correct display from a menu.

With the Tomorrow.io Weather MCP App, she only needs to ask in ordinary language. Its listing in the Claude marketplace says the user asks a question and Claude renders the right widget automatically. The listing offers three sample questions: "What's the weather in Tokyo?", "Compare air quality in LA and Beijing", and "Is there wildfire risk near me?" They cover a forecast for one city, an air quality comparison between two cities, and a wildfire question about the user's own area. She types her question the way she would say it aloud, and according to the listing, Claude chooses which widget to show.